Advisors, long Claude Haiku 4.5 sessions, the `multiagent_20261001` type, async tools and the Files API are the five features to deal with if you used them on self-hosted Claude Managed Agents 0.20.0 and plan to redeploy an older release. Make each change while 0.20.0 is still running. The Claude Haiku 4.5 item applies only when returning to 0.16.x or earlier. Scheduled deployments can be left in place, though they won't run until you upgrade again.